The `done/total` count was a row summary element in Claude Code's agent view, the research-preview screen that `claude agents` opens for background sessions. Added in v2.1.161, it counted a session's parallel work items, and in the same release the peek panel, used to check on a session, began naming the longest-running parallel work item. The count did not stay: v2.1.205 replaced it in row summaries with the session's own one-line report.